**We added a policy file, and a PR merged while Claude Approvals still said it was waiting on review. Why didn't it block?**

Adding the file isn't enough to block merges. The **Claude Approvals** check blocks a merge only when two things are true: you have made it a required check in GitHub, and the policy is enforced.

If the check is left optional, a pull request can merge without human review. Also look at the check's title: one that starts with **(observe mode)** means the policy wasn't enforced when the check ran, so it was showing what the policy would decide. Make the check required and enforce the policy to get blocking. Claude Approvals is in public beta on Team and Enterprise plans.